`skills/onboarding/references/miller-demo.md` is a file in Anthropic's Claude for Financial Advisors plugin, kept in the GitHub repository anthropics/claude-for-financial-advisors. It holds a fictional sample client document titled "Quarterly Review Prep — Jordan & Casey Miller". The file illustrates the output of `/pre-meeting`, the plugin skill that builds a client review prep document, as it would look for a real household once an advisor has connected their systems.